**Q: Our old Claude apps gateway ran fine with a blank `email_domain`. Why does the newer one refuse? It seemed harmless.**

The blank value had real access consequences. Before v2.1.232, the Claude apps gateway started even when matcher values were empty or malformed. A policy whose `email_domain` was empty and that had no `groups` list then matched every authenticated user, instead of the narrower set you probably intended. An empty entry in `admin_groups` could grant admin access.

From v2.1.232, the gateway checks each policy's `match` block and the `admin_groups` list at boot and stops with an error that names the bad field. To get it running, write one bare domain such as `example.com` in `email_domain`, and remove blank entries from `groups` and `admin_groups` in `gateway.yaml`.